**Sample compile of the ad creative acceptance policy**

The Claude Cookbook guide "Content policy enforcement with Claude", published August 13, 2026, includes the output of a sample run. In that run, Claude compiled the ad creative acceptance policy cleanly in round 0, meaning the validator found no problems in the first reply. The result had 22 rules, 6 derived fields (model-judged values) and 2 uncompilable clauses. The policy is synthetic, made up for the guide, and must not be used as compliance guidance.